Priya's team of four is working on a renewal with a logistics customer. Whenever someone wants to know where the deal stands, Priya opens the customer relationship management (CRM) system, then scrolls back through the team's channel and stitches the two together by hand.

Claude Tag, which is Claude added to a team's channel as @Claude, fits this job, provided the CRM is connected to that channel. Anyone on the team can ask for the deal's status right there, for example: "@Claude where does the logistics renewal stand?" Claude Tag builds its answer from two places: the CRM record and what the team has said about the account in that channel. Priya gets both in a single answer, which is the combination she had been assembling herself.